During her first week at a fitness-class startup, junior engineer Hana finds a library file in the Android project that powers live sessions. She asks where that file fits in the app's design and which part of the code is meant to represent it.

The file is `mobilertc.aar`, and the partner-built Zoom plugin in Anthropic's knowledge-work-plugins repository gives it a specific place. In the plugin's architecture for Zoom Meeting SDK Android apps, the SDK facade layer consists of the `mobilertc.aar` interfaces and controllers.

That facade is one of four layers. The others are the app UI layer (an Activity, Fragment or Compose wrapper), the meeting orchestration layer (a state machine for init, auth, join and start) and the backend signing service. When Hana labels the project's parts, the interfaces and controllers from `mobilertc.aar` go under the SDK facade, separate from the screens and the state machine.